**Code review: a Python script that audits Claude Tag channels**

The script under review calls the Claude Tag API (beta, Claude Enterprise only) with an Enterprise Admin API key in `ANTHROPIC_API_KEY`.

```python
client = anthropic.Anthropic()

channel = client.beta.organization.claude_tag.slack_channels.retrieve(
    "slch_011CZkZmRt4vNq8sHbYw2KdX"
)

if not channel.settings.enabled:
    print("Claude is off")

if channel.updated_at > last_seen:
    print("A setting changed")
```

Here `last_seen` is the timestamp that the script saved on its previous run.

**Comment 1: the call itself is right.** Get Slack Channel expects the `slch_` ID that a lookup returns, and the script supplies one.

**Comment 2: "Claude is off" can be false.** The request doesn't include `include_inherited` (spelled `includeInherited` in Java and PHP, `IncludeInherited` in C# and Go), so only stored values come back. If the channel inherits `enabled`, the JSON has `null`, and the `not` test treats that as off. To decide whether Claude is on, read what applies in the channel, not just what is stored on it.

**Comment 3: "A setting changed" claims too much.** Setting changes made through the API, claude.ai or Slack do push `updated_at` forward, but so can changes that no response exposes. Use the later value as a cue to fetch the channel again and compare the settings themselves.

**Comment 4: some changes slip past the check.** An attached or detached Claude Tag Bundle leaves `updated_at` alone unless something else moves it, so look up where the Bundle is attached if attachments matter to the audit. A person's reply mode change might also go unrecorded in the timestamp when the channel is shared across an Enterprise Grid's workspaces.